**Questions and answers before adopting Claude citations**

*What does the feature give an application?* Citations grounds Claude's responses in source documents included in the request. It returns the exact passages supporting each claim, which lets a team verify answers and show sources to the people using the product.

*Is it a beta?* No. Its status is stable.

*Which models can use it?* All active Claude models support it. Examples include `claude-opus-5-6`, `claude-sonnet-5-6`, `claude-haiku-5-5` and `claude-fable-5-2`.

*Does it work outside Anthropic's own API?* Yes. Besides the Claude API, citations is stable on Amazon Bedrock and its bedrock-runtime variant, on Claude Platform on AWS and on Microsoft Foundry. It is also stable on Claude Models on Google Cloud, whether Anthropic managed or Google managed.

*How does it relate to zero data retention?* The feature is listed as eligible for zero data retention, abbreviated ZDR, with restrictions that apply to Covered Models.

*Why not simply ask Claude in the prompt to cite its sources?* The feature offers a guarantee tied to how it is built. Because the API parses citations into defined formats and extracts the `cited_text` passage directly, each citation contains a valid pointer to one of the documents you supplied.